`write:plugins` is the scope an Enterprise Admin API key uses to call `POST /v1/organizations/plugins/{plugin_id}/versions`, the Claude Enterprise Plugins API request that publishes a new build of a plugin that already exists. The body takes `files[]` and `release_notes`, exactly as plugin creation does. The target must be owned by the organization and sit in a `manual` marketplace. If a member owns the plugin, the request is refused with `403`.